A security lead at an architecture firm asks which credential a new script should carry to fetch the firm's Claude plugin files. The script calls the Download Plugin Version Archive endpoint of Anthropic's Plugins API, `GET /v1/organizations/plugins/{plugin_id}/versions/{version}/content`, which is open to Claude Enterprise organizations only.

Two kinds of credential are accepted. One is an Admin API key whose scope (the permission attached to it) is `read:plugins` or `read:org_audit`. The other is a Compliance Access Key with the `read:compliance_org_data` scope. That last scope is conditional: the endpoint accepts it only while the Compliance API is enabled. If the firm has not enabled the Compliance API, the script needs an Admin API key with one of the first two scopes.